**Decision guide: which writing task fits which grade**

The `k12-lesson-plan-creation` skill from Anthropic's `anthropics/k12-teacher-skills` repository changes the writing demand of an English language arts lesson by grade.

**If the class is grade 3 or 4,** assign opinion writing. **If it is grade 5,** assign argument with evidence. Either way the prompt is text-dependent, for example "Using evidence from paragraphs ___ and ___, explain how the author shows…", and the lesson ends with an Exit Ticket of one text-dependent question that requires inference or craft analysis.

**If the class is grade 6 or 7,** the task is claim + evidence + reasoning, and the structure is modeled for students. **By grade 8,** argument includes a counterclaim, which is a non-negotiable for the band. Throughout grades 6–8, summary does not qualify: the task needs an arguable claim that students must cite the text to support. Pair a literary text with an informational source where possible. The phase before writing, Vocabulary & Craft, covers 1–2 Tier 2 words and one craft focus, and students analyze its effect instead of only spotting it.

**If the class is in grades 9–12,** ask how and why rather than just what, with attention to the effect on a specific audience in a specific rhetorical context. This band's non-negotiables require a counterclaim by grade 11, and rhetorical analysis must attend to audience, purpose and context.

**If a grades 9–12 text seems too hard,** keep it whole. The skill calls for full texts at full difficulty, which excludes excerpting around hard passages, giving summaries in place of originals, and pre-explaining.